Eight surfaces of the Zoom client can host a Zoom App, according to the Zoom Apps SDK reference in the partner-built Zoom plugin (Anthropic's knowledge-work-plugins repository), and each has its own running context name. Three are sidebars: the meeting sidebar is reported as `inMeeting`, the webinar sidebar as `inWebinar`, and the Team Chat sidebar as `inChat`. The main client panel reports `inMainClient`, and a Zoom Phone call reports `inPhone`. Collaborate mode, where state is shared, is `inCollaborate`. Full-screen Layers rendering is named `inImmersive`, while camera mode is named `inCamera`.